**Do I have to wait for Claude to finish one coding task before starting another in the desktop app?**

No. In the Code tab of Claude Desktop, each conversation is a session, an independent conversation with its own context, and several can run in parallel. To start another, click **+ New** or **New session** in the sidebar, or press **Cmd+N** on macOS or **Ctrl+N** on Windows. The sidebar lists your sessions, and **Ctrl+Tab** and **Ctrl+Shift+Tab** switch between them. Those two switching shortcuts use Ctrl on every platform, including macOS. For example, you can leave one session fixing a bug, press Cmd+N, and start a refactor in a second session with its own chat history.